# How to send a Claude Messages API request through Microsoft Foundry with curl

The Claude Messages API takes a list of conversation turns and returns the model's next message. On Microsoft Foundry you reach it with a POST request assembled in five steps.

1. **Build the URL.** Your Foundry resource is the subdomain of `services.ai.azure.com`, and the path is `/anthropic/v1/messages`. With the resource stored in `ANTHROPIC_FOUNDRY_RESOURCE`, the address is `https://$ANTHROPIC_FOUNDRY_RESOURCE.services.ai.azure.com/anthropic/v1/messages`.
2. **Authenticate.** Pass your key in a header called `api-key`, filled from `ANTHROPIC_FOUNDRY_API_KEY`. Use double quotes around this header so the shell expands the variable.
3. **Set the version and content type.** Both travel as HTTP headers: `anthropic-version: 2026-10-21` and `Content-Type: application/json`.
4. **Write the body.** Include `max_tokens`, `messages` and `model`. This request uses Claude Opus 5.5, whose ID on Foundry is `claude-opus-5-5`.
5. **Set curl's time limit.** Anthropic's non-streaming example for Foundry, which sends `"stream": false`, runs curl with `--max-time 600`.

The finished command:

```bash
curl https://$ANTHROPIC_FOUNDRY_RESOURCE.services.ai.azure.com/anthropic/v1/messages \
    -H 'Content-Type: application/json' \
    -H 'anthropic-version: 2026-10-21' \
    -H "api-key: $ANTHROPIC_FOUNDRY_API_KEY" \
    --max-time 600 \
    -d '{
          "max_tokens": 1024,
          "messages": [{"content": "Hello, world", "role": "user"}],
          "model": "claude-opus-5-5"
        }'
```

The `max_tokens` value of 1024 is the most tokens the model generates before stopping, and the model may stop earlier. The single `user` turn is the prompt that Claude answers.